**Where the names in `actor.groups` come from**

`actor.groups` lists a user's groups by name in Inference hooks requests, the calls Anthropic makes to a Claude Enterprise organization's AI security server. It includes groups created in claude.ai and groups provisioned by your identity provider. Names have two weaknesses as rule keys. Two groups may share one, in which case a rule matching it applies to both. A name may also change, and a group that is renamed falls outside the rule from then on.